Oskar's launch script adds an internal MCP server to each Claude Code session with `--mcp-config` and passes the child a hand-picked set of environment variables. Partway through sessions, his server gets stopped.

The cause can be a dropped variable. In Claude Code self-hosted environments (public beta on Team and Enterprise plans), the runner gives the wrapper script `CLAUDE_CODE_REMOTE_MCP_CONFIG`, available in Claude Code v2.1.299 or later. It is the path to a file in `CLAUDE_CONFIG_DIR`, the per-session config directory, that holds the MCP servers delivered by the control plane.

A wrapper that rebuilds the child's environment must carry three runner-set variables over unchanged: `CLAUDE_CODE_REMOTE_MCP_CONFIG`, `CLAUDE_CODE_REMOTE`, and `CLAUDE_CODE_ENVIRONMENT_KIND`. If `CLAUDE_CODE_REMOTE` reaches the child while either of the other two doesn't, the child stops the stdio, HTTP, and SSE servers that the wrapper added with `--mcp-config` when an update of the delivered servers omits them. Oskar forwards all three.